**Decision guide: which route should an MCP server take into Claude Code?**

Claude Code reaches external tools through MCP (Model Context Protocol) servers. The right route depends on where the server already lives and who hosts it.

**It is configured in Claude Desktop, and you're on macOS or WSL.** Import it with `claude mcp add-from-claude-desktop`, which offers a dialog for selecting servers. Include `--scope user` if they belong in your user configuration, and check the outcome with `claude mcp list`. The command is limited to macOS and Windows Subsystem for Linux, so other platforms need a different route.

**You sign in to Claude Code with a claude.ai subscription.** Add the server as a connector, the claude.ai name for an MCP server, at claude.ai/customize/connectors, and complete its authentication in claude.ai. On a Team or Enterprise plan, an Owner can add servers for the organization.

**You want Anthropic-hosted Microsoft 365, Gmail, or Google Calendar.** Connect it at claude.ai/customize/connectors. Putting its URL into `claude mcp add` or `.mcp.json` and trying to sign in produces `is Anthropic-hosted and doesn't support local OAuth`. If you already made such an entry, delete it:

```bash
claude mcp remove <name>
```

Once the entry is gone and the service is connected on claude.ai, the connector turns up in Claude Code automatically.

**You have the same URL in both places.** The server added in Claude Code takes precedence. `/mcp` then marks the claude.ai connector as hidden and explains how to remove the duplicate, should you prefer the connector.